Under version 2026-07-28 of the Model Context Protocol (MCP), each request stands on its own: it is self-contained and stateless, and capabilities are negotiated on a per-request basis. The messages exchanged between clients (connectors in a host LLM application) and servers (services offering context and capabilities) are formatted as JSON-RPC. The specification groups these properties under the name base protocol.